**Cloud platform endpoints for Claude API requests**

Claude Platform on AWS and Claude Models on Google Cloud (Anthropic managed) each take API requests at the cloud provider's endpoint, so Anthropic's inbound IP addresses aren't the destination.

- Claude Platform on AWS: `aws-external-anthropic.{region}.api.aws`, with `{region}` replaced by the workspace's AWS region. The name resolves to AWS IP address ranges.
- Claude Models on Google Cloud (Anthropic managed): `claude.googleapis.com`, a Google Cloud gateway that forwards requests to Anthropic.